**Q: I've already set up `claudeMdExcludes` and some `Read` deny rules in our monorepo. Would a code intelligence plugin be redundant at this point?**

No, they solve different parts of the context problem and work well together in Claude Code. `claudeMdExcludes` stops matching CLAUDE.md files from loading, and `Read` deny rules in `permissions.deny` block Claude from opening paths such as vendored or generated code. Both keep irrelevant material out of Claude's context.

What they leave behind is your real code, which can still be large. A code intelligence plugin connects Claude to a language server, so Claude can locate a definition directly instead of reading through all those remaining files. The settings are independent and layer on each other. The plugin does require the language server binary on each developer's machine.